Before quoting that one utility's shares beat another's over the past year, a financial journalist wants to know that both were measured from the same starting day. The earnings-preview-single skill in the S&P Global plugin (Anthropic's financial-services repository) sets a rule for this in its Phase 6 calculations. For stock returns over YTD (year to date), 1-year, 30-day and 90-day windows, it tells Claude to find the common first date across all tickers in `prices.csv` and then compute returns from that date. A later cross-check in the same phase verifies that the base dates are identical across tickers. The skill's sample rows in `calculations.csv` show tickers D and DUK sharing one `base_date`:

```
D,yoy_return,+17.6%,(end-start)/start,"end=65.46,start=55.67,base_date=2025-02-19"
DUK,yoy_return,+13.0%,(end-start)/start,"end=126.32,start=111.79,base_date=2025-02-19"
```